**Q: Once I've matched my data to the template, is there a review step before I start styling slides with the pitch-deck skill?**

A: There is. The content mapping reference (`slide-templates.md`) in the Pitch Agent plugin's pitch-deck skill, found in anthropics/financial-services, includes a Mapping Verification Checklist to run before moving to formatting. Mapping here means matching source data to the parts of a pitch deck template, and the checklist verifies that this work is complete. It has four categories: Data Completeness, Data Accuracy, Logical Consistency and Source Attribution. Each category is a short list of checkbox items; Data Completeness, for example, includes confirming that every template placeholder has mapped source data.